Inside a chemistry homework helper sits a hand-written loop: when Claude declines a student's question, the app catches the refusal and resends the prompt to a second model. The team would like to delete that loop.

Server-side fallback can take over this job. It is a beta feature in which the Claude API retries a refused request on another model and returns one response. Send the `server-side-fallback-2026-07-01` beta and add the `fallbacks` field to the request, either as a list of up to three entries naming permitted fallback models or as this string:

```json
"fallbacks": "default"
```

Supported models include `claude-opus-5-6` and `claude-sonnet-5-6`. The beta runs on the Claude API and on Claude Models on Google Cloud (Anthropic managed). Only a refusal from a safety classifier triggers the retry, and some refusal categories are never retried. The app still retries rate limit and overload errors itself.